**The file copy decision: benefit and cost**

The file copy before a manual sandbox stop on self-hosted Claude Managed Agents has one benefit and one cost. It preserves the session's files, which the stop can delete if the session has already ended. It also delays the stop, because the sandbox's code runs for the whole time that you're copying. Decide before you stop the sandbox. Separately, the manual stop loses memory edits that the worker has not yet uploaded.